An online shop's back office shows staff two buttons, "Go ahead" and "Stop", whenever the inventory agent pauses before using a tool. The Go handler receives the click as a boolean named `clickedGoAhead` and has to turn it into something the platform accepts.

In Claude Managed Agents, a paused tool call is answered with a tool confirmation event, and its `Result` field takes one of two constants in the Go SDK's beta API: `anthropic.BetaManagedAgentsUserToolConfirmationEventParamsResultAllow` or `anthropic.BetaManagedAgentsUserToolConfirmationEventParamsResultDeny`. The two buttons map directly onto them:

```go
result := anthropic.BetaManagedAgentsUserToolConfirmationEventParamsResultDeny
if clickedGoAhead {
    result = anthropic.BetaManagedAgentsUserToolConfirmationEventParamsResultAllow
}
confirmation := &anthropic.BetaManagedAgentsUserToolConfirmationEventParams{
    ToolUseID: current.ID,
    Result:    result,
}
```

`current` is the streamed event for the paused call. The handler puts `confirmation` in the `OfUserToolConfirmation` field of an event and sends it with `client.Beta.Sessions.Events.Send`. A refusal is sent the same way as an approval, with only the constant differing.